**How can I tell if a student has built a good working setup with an AI? What would I look for?**

Claude Academy's Teaching AI Fluency course calls such a setup a cognitive environment, a space of shared context in which humans and AI work together effectively, and it names three things that successful ones include. The first is shared vocabulary between the student and the AI. The second is established interaction patterns. The third is some mechanism for building on previous exchanges. When you read through a student's conversations with an AI, check for those three features. The list comes from the course's lesson on the Description-Discernment loop, which deals with sustained, iterative collaboration.